When required rates are missing, the quote-build skill in Anthropic's Claude for Manufacturing plugin still produces everything those rates do not touch. That includes material at the price actually paid on a named purchase order with its date, the setup amortization structure at each quantity with the dollar values blocked, outside processing and tooling where sourced, and the date check against shop load. The skill names each missing rate and both ways to set it: saying "update our labour rate" to record it on the plant's rates page, or setting `MFG_LABOR_RATE` / `MFG_BURDEN_RATE` in the environment.